Instead of line-by-line feedback, a junior developer finds one comment from Claude on her pull request, starting with a warning sign. She worries that her code was rejected.

The comment says nothing about her code. When an organization's budget can't cover a review, Code Review in Claude Code skips the review, and Claude posts a comment on the pull request that begins with "⚠️ Code review skipped". The rest of the wording gives the reason, such as the monthly spend limit for Code Review, the repository's own monthly limit, or an empty usage credits balance, so she should read the whole comment before asking an Owner for help. A **Claude Code Review** check run titled **Code review declined** appears in some of these cases, but not all, so she may see only the comment.